# How a Claude Academy completion badge is earned and how long it lasts

Claude Academy, Anthropic's free learning site at academy.claude.com, records a finished course with a completion badge. Quizzes are the test of completion. A learner must pass every lesson quiz in the course, along with the final assessment if the course includes one. Working through all the lessons without passing those quizzes earns nothing. When the last required quiz is passed, Academy issues the badge immediately.

Failing a quiz costs very little. Someone who misses the final quiz sits that one quiz again and does not repeat the course, because Academy keeps their lesson progress and every quiz they have already passed.

The same protection applies when Anthropic revises a course. Passed quizzes remain passed after an update, and a badge that was already earned remains valid, since an update never revokes one. A learner who is partway through when the update arrives may occasionally find new or changed lessons or quizzes to finish before the badge is issued, but does not start again from the beginning. A course that is already complete needs no second run unless Anthropic announces otherwise.

Completion badges have no expiry date. Each one states that the learner completed the course in the form it had at the time, and the badge's verification page displays the issue date. The release of a new Claude version does not trigger any required re-certification. If a course has been substantially updated, a learner may choose to take it again.